**Our worker process crashed and restarted mid-session. How do we avoid running a tool twice, and what about the job that died with it?**

With async tools in Claude Managed Agents, a call can wait on you while the session is `running`, so the latest idle might not list it. Find such calls in the event history, shown here in Python:

```python
history = [e for e in client.beta.sessions.events.list(session.id) if e.processed_at]
```

A set of handled event IDs keeps a reconnecting client from starting a call twice, but an in-memory set is empty after a restart. The history also lists answered calls, so check your own record before starting one. For a recorded call, send its result when you have it. If the work was lost, send an error result that says the outcome is unknown.